**The initials menu in the Claude Console**

Your initials, in the bottom left corner of the Claude Console, open a menu that shows all the accounts tied to your logged-in email address. A member of multiple Console organizations under the same email uses it to switch:

1. Click your initials in the bottom left corner.
2. Select the desired account.
3. Look for the check mark, which indicates the active account.